**Design note: a spending dashboard on the legacy Usage and Cost API**

*Goal.* A team with a Claude Console organization wants a dashboard showing daily token trends and prompt caching efficiency, with alerts when spending crosses a threshold. These are common uses of the Usage and Cost API, along with cost attribution by workspace for chargebacks and CSV export for finance teams. The API is legacy; a new integration should use the beta Usage and Cost Analytics API, but this team is extending an existing one.

*Fetching.* One background job calls the API and stores the results, and browsers read from that cache. Sustained polling is supported at once per minute. Brief bursts at a higher rate, such as walking through paginated data, are acceptable, but a dashboard with frequent updates should rely on cached results.

*Freshness.* The API returns a time bucket, meaning one fixed aggregation interval, only after the interval ends. The current UTC minute, hour, or day never appears in results, so charts end at the last closed bucket.

*Budget alerts.* The cost endpoint, `/v1/organizations/cost_report`, has daily (`1d`) granularity and nothing finer. Each UTC day becomes visible after it ends, and the most recent day may still be incomplete. Alerts built on it therefore evaluate finished days, and the job re-fetches the newest day before treating it as settled.

*Breakdowns.* The cost panel requests `group_by[]=workspace_id` for team totals and `group_by[]=description` for detail. The second grouping returns parsed fields including `model` and `inference_geo`, which the panel uses as chart labels.